**I'm seeing duplicate Claude API spans in my backend. Also, can a telemetry destination get switched off on its own?**

Duplicates are expected. The Claude API sends its spans (beta) to a telemetry destination, the OTLP endpoint registered in the Console, as OTLP/HTTP protobuf compressed with gzip, and delivery is at least once. Deduplicate on trace ID plus span ID. A working destination is marked Healthy within about a minute of the first span.

And yes, the API can disable a destination. That happens if it redirects, if it resolves to a private IP, or if it fails for 24 hours straight. Spans are dropped while a destination is disabled.